**I've been copying Number Management paths out of the Zoom plugin's examples folder. That's the most reliable place for them, right?**

It isn't. The Zoom plugin's reference file, `skills/rest-api/references/number-management.md` in `anthropics/knowledge-work-plugins`, says to use `../examples/` "for orchestration patterns, not as the canonical source of path names." The reference file itself is the one intended for endpoint discovery and inventory. Its methods and paths are generated from the `paths` object of the official Zoom API Hub OpenAPI document. Take a path such as `/number_management/allocation` from the reference file, and turn to the examples folder when you want orchestration patterns.